**Q: I keep seeing "managed agents" mentioned for the Claude API. What are they, and do I have to apply for access?**

No application is needed. Managed agents are enabled by default for every Claude API account, with no special access.

A managed agent on Claude Platform is an agent loop (the repeated cycle of calling the model, running tools and continuing) that runs on Anthropic's infrastructure instead of your own server. You describe the agent once, give it an environment to work in, and start a session, which is a single run of that agent. Anthropic runs the loop from there, and your app streams events back as the agent works: its text, the tools it picks, the results and its replies.